An operations lead at a small advisory firm is reading through the instructions her advisors' assistant follows. She noticed that warnings about client funds arrive from two different queries to the firm's portfolio platform, and she wants to know whether the same handling applies to both.

It does. Claude for Financial Advisors, Anthropic's plugin in the GitHub repository anthropics/claude-for-financial-advisors, keeps these instructions in `partials/rules/fund-health.md`. The file covers fund-health content that a connected platform returns about a portfolio's holdings, which means two things: the platform's health flags on the funds held, and the fund ideas beside them. The rules hold whichever read returns that content. A read is a request for data from the platform, and it may be the platform's fund-health read or a further read such as concentration and flagged issues. She can therefore check both queries against one file.